# Marketplaces in Claude Code: catalogs of plugins

A Claude Code plugin is a directory of components, such as skills, agents, hooks and MCP servers, that Claude Code installs and loads as a single unit. Most plugins reach a user through a marketplace. In this sense a marketplace is a repository or a directory that contains a file at `.claude-plugin/marketplace.json`, and that file lists plugins together with the place from which each one is fetched. It works as a catalog that points to plugins, and it is not a hosted store.

The path from catalog to session has three stages. The marketplace lists a plugin, the user installs that plugin, and Claude Code loads the components inside it. A marketplace needs to be added only once. After that, its plugins are installed by name, as in this example:

```
commit-commands@claude-plugins-official
```

Here `commit-commands` is the plugin and `claude-plugins-official` is the marketplace that lists it.

That marketplace name also carries meaning, because a name sorts a marketplace into one of three tiers. Official marketplaces carry one of Anthropic's official names, which include `claude-plugins-official` and `claude-code-plugins`. Community marketplaces carry one of Anthropic's community names, for example `claude-community`. All remaining marketplaces are third-party. Claude Code accepts the official and community names for marketplaces whose source is a repository under `github.com/anthropics/`.

One similar term causes confusion. Claude Marketplace is a website, found at claude.com/marketplace, where people browse plugins, connectors, partner products and service partners. Despite the name, it is a different thing from a plugin marketplace, and the command `/plugin marketplace add` is not used to add it.